Which runtime executes a sandbox pod, and which nodes can that pod land on? For self-hosted Claude Managed Agents on Kubernetes, a single resource answers both questions. An operator moving sandboxes to the standard container runtime `runc`, on nodes set aside for them, creates this resource and names it in the sandbox values file `cma-values.yaml`. The resource is a Kubernetes RuntimeClass.